A lab manager lets Claude Code reorganize analysis scripts on a machine that also holds months of measurement results. He once saw it stop and ask before deleting the project folder, and he concluded that the results can't be changed or overwritten.

That conclusion goes too far. What he saw is Claude Code's check on critical-path removals: in the `default` permission mode, an `rm` or `rmdir` command recognized as removing the working directory or another critical path needs approval. Under the sandbox's auto-allow mode, some such removals in inline scripts run without it. The check is a permission gate, not a sandbox, so it doesn't define where the agent can write. To control what the agent can write, he should use filesystem controls, for example mounting only the needed directories and preferring read-only mounts.